**Q: After years of running vendor matters I'd like comparisons across them. If I turn cross-matter context on in litigation-legal, will every task pull in all my matters?**

It won't. When the `Cross-matter context:` flag in the practice-level CLAUDE.md is `on`, the `matter-workspace` skill in Anthropic's litigation-legal plugin permits reading across matter folders only when you explicitly ask. The skill's own example of such a request is "compare our position on liability caps across the last five vendor matters". Without a request for a cross-matter view, the default remains to load only the active matter, the one named on the `Active matter:` line. Setting the flag to `on` makes the wider read possible, and your explicit request is what triggers it.